**I called `AddTools` in the Anthropic Go SDK tool runner after a paused turn, and the change was missing from the very next request. Bug?**

That is expected. The runner sends a `pause_turn` message back unchanged so the API resumes the turn, and the API does not take a tool change directly after a paused turn. Your pending changes therefore go out one request later. They also wait if the runner starts by resuming a stopped turn.

Compaction, which replaces the message history with a summary, interacts with this too. A compaction requested with `CompactBeforeNextTurn` carries the pending tool changes, except when that compaction follows the final message. Mid-run tool changes need the `inline-tools-2026-09-15` beta and `CompactBeforeNextTurn` needs `compact-2026-09-04`. The runner adds neither, so pass them in `Betas`.